**Fetching what a Code Artifact currently contains**

For the current content of an Artifact, Anthropic's Compliance API takes a GET request whose only path identifier is the Artifact's `artifact_id`:

```
GET /v1/compliance/apps/code/artifacts/{artifact_id}/content
```

The content is streamed back in chunks as the body of the response, which gives no `Content-Length`. Download Code Artifact Content is the name of this endpoint, one of four in the API's Code section.